**Lookup guide: finding a stub tool by subject**

The stub plugin appears in the Claude marketplace on claude.com under the description "Super simple AI native accounting." Its listing shows tools, the plugin's named operations, in alphabetical order. A reader who starts from an accounting subject can use the groupings below, which sort the listed names by the nouns they contain.

**Documents.** The listed names are `add_document_line`, `add_document_item_salestax`, `delete_document_line` and `delete_document`.

**Journals.** One name adds and one deletes: `add_journal_line` and `delete_journal_entry`. The first refers to a line and the second to an entry.

**Sales tax.** Besides `add_document_item_salestax`, stub lists `add_entity_salestax`, `add_entity_salestaxes` and `add_salestax_to_entities`. Every one of the four starts with `add_`.

**Income and expenses.** Creation is represented by `create_income_expenses_bulk`, and deletion by `delete_income` and `delete_expense`.

**Accounts and assets.** All three names here are creation tools: `create_account`, `create_bank_account` and `create_asset`.

**Clients, suppliers and products.** This group consists of deletion tools, namely `delete_client`, `delete_clients_bulk`, `delete_supplier` and `delete_product`.

**Tags.** The pair is `create_tag` and `clear_entity_tags`.

**Files, folders and messages.** Three different verbs are used, in `attach_file`, `create_folder` and `delete_message`.

As an example, someone asking which stub tool names mention a document line would find two, `add_document_line` and `delete_document_line`. A question about clients leads to a singular name and a bulk name, and one about suppliers leads only to `delete_supplier`.